A developer maintains an internal code review bot at a telecom company whose organization has Legacy zero data retention (Legacy ZDR). An admin says that setup after the Enterprise Frontier Safeguards (beta) approval is complete. The developer wants proof before switching the bot to a Covered Model, a model that requires data retention.

One Claude API call tests the data retention exemption, which lets an organization use supported Covered Models under Legacy ZDR. The developer sends a request to a supported Covered Model from a Legacy ZDR workspace in an organization set to internal use.

- If the exemption is in place, the request succeeds.
- If it isn't, the request fails with a data retention error.

The choice of model affects how to read a failure. A model that the exemption doesn't support returns the same error, so the developer confirms that the model is supported before concluding that the exemption is missing.